**Auto-formatting and auto-linting in Claude Code**

Running a formatter or linter each time Claude Code finishes a tool call successfully is a job for a hook, meaning code that executes deterministically at a set point in the loop. The event that fits is PostToolUse. It suits follow-up work and can pass text back to Claude. It can't prevent the call itself, because that call is complete before the hook starts. Stopping a call in advance requires the PreToolUse event instead.